Whether automated cloud work with Claude counts as generally available depends on the product it is created in. In claude.ai chat and Claude Cowork it is generally available for Enterprise organizations that have turned on Chat and Cowork unified. A team that automates coding work should still expect possible changes to limits, behavior, and the API surface, even on Enterprise, because the Claude Code version of cloud scheduled tasks remains a research preview.